**`kubectl delete`, `helm uninstall` and `get pods` after an archive**

These four commands stop and verify a compromised Claude Enterprise MCP tunnel's Helm install. They cut open calls and run only after the Owner has archived the tunnel:

```bash
kubectl delete deployment,replicaset -n mcp-tunnel -l app.kubernetes.io/instance=mcp-tunnel --cascade=orphan
kubectl delete pod -n mcp-tunnel --grace-period=1 \
  -l app.kubernetes.io/instance=mcp-tunnel,app.kubernetes.io/component=gateway
helm uninstall mcp-tunnel -n mcp-tunnel
kubectl -n mcp-tunnel get pods
```

Repeat them if the last one lists a tunnel pod. Only two kinds may stay: `mcp-tunnel-setup` pods of a failed setup Job, until the stored credentials are deleted, and, with Argo CD, finished pods of the `mcp-tunnel-cert-renew` CronJob.